**Where did the review tab in `/permissions` go? Also, it won't let me approve one of the blocked calls in my little split terminal pane.**

The tab was renamed. In Claude Code 2.1.314 (October 30, 2026), the `/permissions` review tab became Recently blocked, and its footer started stating what pressing Esc will do with the rows you have marked.

The refusal you hit came in the same release. Recently blocked was changed to reject approval of any call that you can't read in full, and a call that the terminal is too short to display counts as one. In a small pane, the terminal's height may be the reason the approval is refused.